Five sets of lessons sit in one GitHub repository, and a university lecturer planning a term of study group sessions needs to know which to assign first and which to save for the end. The README of anthropics/courses, the repository of Anthropic's educational courses, answers this directly: "We suggest completing the courses in the following order."

1. Anthropic API fundamentals
2. Prompt engineering interactive tutorial
3. Real world prompting
4. Prompt evaluations
5. Tool use

The sequence starts with the essentials of the Claude SDK, moves to key prompting techniques, and then applies those techniques to complex prompts. Measuring prompt quality comes fourth, and implementing tool use with Claude comes last. Anthropic words the order as a suggestion, so the lecturer can adopt it as the default schedule, opening with API fundamentals and closing with Tool use.